Each Friday, Lena sends her client proof of progress on a gym-booking app. Her habit has been to film her monitor with her phone while the app runs beside her Claude conversation, and the clips come out shaky.

Claude Code Desktop's iOS Simulator pane, which shows the app on a simulated device, captures the screen itself. **Cmd+S** saves a screenshot and **Cmd+R** saves a screen recording, and the pane's capture buttons do the same two jobs for anyone who prefers clicking. The files are saved to her Desktop, ready to attach to an email.

The pane is in public beta on macOS and is offered on Pro, Max, Ultra, Team, and Enterprise plans. It isn't available in Enterprise organizations that have a HIPAA configuration enabled, or through a third-party provider.